**How to check whether and where a workspace's traces are delivered with Terraform**

The `anthropic_telemetry_destinations` data source in the Anthropic Terraform provider (public beta) lists an organization's telemetry destinations, the registered OTLP/HTTP endpoints that receive exported traces. The following configuration fetches the destinations that cover one workspace and prints their trace settings. Replace the placeholder with a real workspace ID.

```hcl
data "anthropic_telemetry_destinations" "covering" {
  workspace_ids = ["wrkspc_..."]
}

output "trace_settings" {
  value = {
    for d in data.anthropic_telemetry_destinations.covering.items :
    d.id => d.traces
  }
}
```

1. **Confirm coverage.** The `workspace_ids` filter returns only destinations that cover at least one listed workspace. Each item describes its own scope in the read-only `workspaces` block, whose nested attributes are `all`, `exclude` and `include`.

2. **Read the trace settings.** Every item's `traces` block is read-only and contains the String `content_mode`, the Boolean `enabled`, the String `endpoint_url` and the Number `max_content_bytes`.

3. **See whether traces are on.** `traces.enabled` tells you whether the destination receives traces. Filled-in values elsewhere in the block are not evidence of delivery, because a destination with `enabled` set to false keeps its other settings. Check the item's separate `state` attribute as well, since the filter can match destinations in either state, enabled or disabled.

4. **Work out the address.** When `traces.endpoint_url` has a value, it is the full URL that the API posts traces to, shown exactly as it was registered. A `null` there means that the destination has no trace-specific URL. In that case take the item's top-level `endpoint_url`, which the output above does not print, and add `/v1/traces`, because that is the address the API uses.